**The memory tool in the Claude API**

An agent that runs for a long time needs somewhere to keep what it has learned, because the context window, the tokens the model works with on a given request, is finite. The Claude API offers a first-party memory tool for this purpose, with the tool type `memory_20250818`. Memory is structured note-taking. The agent writes notes to persistent external storage, exposed as a `/memories` directory, and uses them to track progress across tasks and sessions without holding everything in active context.

Enabling `memory_20250818` also changes the instructions the agent receives. The tool auto-injects a system prompt that establishes two habits. One is a check-memory-first protocol, and the other is an assume-interruption mindset. The injected text includes these words:

> ALWAYS VIEW YOUR MEMORY DIRECTORY BEFORE DOING ANYTHING ELSE... Your context window might be reset at any moment

That prompt takes care of the basic mechanics of using memory. Its most visible effect comes at the start of a session, where viewing `/memories` becomes the agent's default first move. This opening look at the directory is how a new session discovers notes that earlier sessions left behind.

The pattern that results is called just-in-time retrieval. An application could load all prior knowledge into the first prompt of each session. With the memory tool, the agent instead pulls the relevant pieces from `/memories` on demand. A research agent in the Claude Cookbook tutorial on context engineering (March 20, 2026) showed the sequence: it listed the directory on its first turn, saw one notes file, opened that file on its second turn, and built on those findings.